**Design note: where the 30-day retention setting belongs**

**Context.** Our product is built on Claude, our organization has Legacy zero data retention (ZDR), and we are an eligible platform offering ZDR on Covered Models to customers we have confirmed as eligible. We access Claude through Claude Platform on AWS.

**Separation method.** On Claude Platform on AWS, and equally on Claude Models on Google Cloud (Anthropic managed), traffic is separated with workspaces. We specify the workspace on each request and do not create a key for each one. A deployment on Microsoft Foundry would require asking our Anthropic account team how to separate traffic.

**Main risk.** New workspaces follow the organization's Legacy ZDR setting. After the Platform Zero Data Retention terms are accepted, the Covered Models those terms name work in every ZDR workspace we have, the default one included. We therefore block Covered Model requests for non-eligible customers until their workspace has 30-day retention.

**Where we turn retention on.** The change targets "All other customers," the workspace for customers who aren't eligible. In the Claude Console, an Admin or Owner selects that workspace from the dropdown, selects "Standard data retention (30-day retention)," clicks "Save," and accepts the terms in the confirmation dialog.

**Where we leave it off.** The "Eligible customers" workspace stays without 30-day retention. If a request there fails with a 404 or 400 error, on-call engineers must not switch on 30-day retention as a fix.

**Sequencing.** Because we use a cloud platform, we contact the account team before accepting the terms, and we move eligible traffic only after they confirm ZDR is on.